Every time Hana starts a new side project, she pastes the same setup command from a text file so that Claude can search the Claude Code documentation there too. The tool disappears whenever she opens a different folder, and she has no wish to push it on collaborators.

User scope in Claude Code solves both problems. The tool is an MCP server, a connection over the Model Context Protocol, and by default `claude mcp add` registers it at `local` scope, active only in the current project. Adding it with `--scope user` makes it active in every project she opens while it stays private to her:

```bash
claude mcp add --scope user --transport http claude-code-docs https://code.claude.com/docs/mcp
```

If she already added it locally in a project, she removes that entry first with `claude mcp remove claude-code-docs --scope local`, because scope is fixed when a server is added.